Having just joined a fintech team as engineering manager, a woman inherits a long list of on/off switches in GrowthBook and has no idea which still matter. She wants to look through them, narrow the list, and find the ones nobody needs anymore. The discovery skills of the GrowthBook Skills plugin, available in the Claude plugin marketplace, serve that purpose. According to the listing, they let users search, filter and audit their inventory of feature flags, and they surface cleanup candidates based on staleness criteria. That gives her a list of flags to consider removing. She configures GrowthBook API credentials with `/growthbook:gb-setup`, then finds and audits existing flags with:

```
/growthbook:flag-search
```

For the candidates she decides to remove, the same plugin offers `/growthbook:flag-cleanup`.